**Serving several audiences with one Claude Agent SDK agent**

A developer whose agent answers both executives and technical readers does not need to build and maintain two agents. Readers who differ in expertise or in what they care about can be handled by writing one markdown file per audience that defines how the agent should write for that group. The agent itself stays the same, and only the selected file changes. In the Claude Agent SDK, this mechanism is called output styles.